An insurance back-office team runs an agent that clicks through an old desktop claims program using screenshots, mouse and keyboard. It worked on Claude Fable 5.1. After the developer changed the model ID to `claude-fable-5-2` on the Claude API, every request failed with a 400 `invalid_request_error`.

The cause is the version of the computer use tool that the agent declares. Claude Fable 5.1 accepts computer use in two forms: the `computer_toolset_20260801` toolset, and the earlier `computer_20251124` tool, which needs the `computer-use-2025-11-24` beta header. Claude Fable 5.2 and Claude Mythos 5.2 support computer use through the toolset. Declaring `computer_20251124` to either model returns that 400 error on every platform except Amazon Bedrock.

The fix is to migrate the integration to `computer_toolset_20260801`. Since Claude Fable 5.1 already accepts the toolset, the team can do that migration first and change the model afterward.